Sensor readings at a commercial greenhouse come from `http://sensors.example.com`, over plain HTTP. The grower's developer stored a token for `*.example.com`, yet Claude's requests arrive without it.

A credential added through the Claude Tag API (beta, Claude Enterprise organizations only) applies only to HTTPS requests on port 443, so the sensor service has to offer that. The request can use any method, but it must match both a host and a path prefix of the credential. The wildcard is fine here: `*.example.com` covers hosts under `example.com` at any depth, though not `example.com` itself. An exact entry such as `api.example.com` covers that single host.

Some requests never get a credential: those that Claude Tag's domain entries don't cover, even when the API accepts their hosts. In an Anthropic-hosted environment, these include requests to GitHub and requests from Claude's fetch tool.